**Q: Finance, health and law are high-stakes, so how does Anthropic's discernment-nudge skill treat a plain "what is X" question in those areas?**

As educational, and therefore exempt from its follow-up questions. The skill, in the anthropics/skills repository, skips purely educational explanations because the user is building understanding rather than about to decide something. That covers definitional and comparison questions even in finance, health or law, as long as the user hasn't described their own situation or asked what they should do. Its example is that explaining what a Roth IRA is isn't advice, while "which one should I open?" is. One caveat applies: if an explanation ends with a recommendation ("…so you should do X"), that recommendation can merit the questions even though the explanation didn't.